When is a travel-itinerary agent really finished? A Ruby developer treats any idle signal as the end and emails the plan to the customer, who now and then receives half a trip.

An idle session in Claude Managed Agents may be waiting on your program. The `:"session.status_idle"` event includes a `stop_reason`, and the type `:requires_action` means that the session needs something from you, such as a decision on a paused tool call. In the Ruby SDK the loop should end only for other stop reasons:

```ruby
stream = client.beta.sessions.events.stream_events(session.id)

stream.each do |event|
  case event.type
  in :"session.status_idle"
    break unless event.stop_reason.type == :requires_action
  else
    # other branches handle messages and tool calls
  end
end
```

With `:requires_action`, the loop keeps streaming. The answers are not sent from the idle branch: each paused call gets its `user.tool_confirmation` at its own tool-use event.